A district reviewer checking a differentiated ELA lesson finds that the teacher's plan spills past its page limit, and she wants to know where to look for the excess.

The ELA reference of Anthropic's `k12-lesson-differentiation` skill identifies the usual culprit. The most common overrun is a Worksheet tasks line that restates student-material content instead of naming it. Worksheet tasks is the row of the plan's Tier Design table that lists each tier's printed tasks in order, with at most 40 words per cell. An entry should name tasks with their printed scaffolds, as in the reference's example: "First read (annotation guide), Central-idea organizer, Summary". Copying out the directions or questions from the handout uses up the plan's budget of about 1,200 words rendered, its 3-page cap in practice.